A parent organization for Claude and Claude Console has a narrow scope: it manages identity and access and nothing else. Specifically, it covers domain verification, single sign-on (SSO) configuration and user provisioning for the organizations linked to it. Billing, invoicing and usage tracking fall outside that scope. Those are handled by each individual organization, and parent organization relationships have no effect on them.